**Reading the status bar, then clicking in the right place**

Ask Claude Opus 5.5, working through the Claude API computer use tool, what the status bar says, and if the text isn't legible at the screenshot's default resolution it inspects that area at full resolution. File names in a sidebar, button labels, line numbers and tab titles prompt the same response. Naming a particular element or region, not the screen in general, is the remedy when no close-up is requested. Any click that follows uses positions from the full screenshot, not from the enlarged picture. The action behind this behavior is `zoom`, a member of `computer_toolset_20260801`.